**Default policy for built-in and custom tools**

*Agent toolset and custom tools, nothing configured. Which policy applies?*

`always_allow`. In the Claude Managed Agents API (beta), both custom tools and the `agent_toolset_20260401` agent toolset default to that permission policy, which means their calls run without a check. The agent toolset's `default_config` field is optional, so the entry below enables the toolset with `always_allow`:

```python
tools=[{"type": "agent_toolset_20260401"}]
```

That Python entry behaves differently on Amazon Bedrock. There, an agent toolset that a request sends with no permission policy gets `auto` (the server allows the call, denies it, or asks you), or `always_ask` (each call waits for approval) where `auto` isn't available.